**Decision guide: choosing an SDK client for Claude on AWS and Google Cloud**

Claude can be reached through several cloud integrations, and each has its own client class in the Claude SDKs. Two of them carry the Amazon Bedrock name and a third also runs on AWS, so the cloud provider alone does not settle the choice.

| Integration | SDK client |
| --- | --- |
| Claude in Amazon Bedrock | `AnthropicBedrockMantle` |
| Legacy Amazon Bedrock (`bedrock-runtime`) | `AnthropicBedrock` |
| Claude Platform on AWS | `AnthropicAWS` |
| Claude Models on Google Cloud (Anthropic managed) | `AnthropicGoogleCloud` |

**If the target is Claude in Amazon Bedrock**, use `AnthropicBedrockMantle`. Model IDs on this integration begin with the prefix `anthropic.`.

**If the application uses `bedrock-runtime`**, it is on the legacy Bedrock integration, whose client is `AnthropicBedrock`. This is a different class from `AnthropicBedrockMantle`. The legacy integration has both global and regional endpoints, and it lacks support for some features.

**If the target is Claude Platform on AWS**, the client is `AnthropicAWS`. Setting it up means working through SigV4 authentication, the precedence order among credentials, short-term API keys, a `workspace_id` and region requirements.

**If the target is the Anthropic managed offering of Claude Models on Google Cloud**, pick `AnthropicGoogleCloud`. Some features are unsupported there as well.

A useful final step is to write down the features the application depends on and compare them with the published list of unsupported features when the candidate is `bedrock-runtime` or the Anthropic managed Google Cloud offering.